**Q: What time savings did Qonto report from its Claude-powered agents? I'm after actual numbers.**

Qonto reported three figures in Anthropic's case study on the company. Bank transfers were sent 2X faster, with no manual beneficiary search, amount entry or reference copying. Client invoices took 3X less time to create, with the agents drafting them. Payroll ran 5X quicker, as a run of 15 to 20 pay slips became one drag-and-drop bulk transfer. In each case the customer still approves before money moves or invoices are sent.